**Hi! I'd like to try memory stores with a self-hosted Claude Managed Agents worker on my MacBook before we move to our Linux boxes. Does macOS work, and does the machine need any prep?**

macOS works. Memory stores, whose contents Anthropic keeps and copies into your sandbox for the session, need a POSIX host: Linux or macOS. Windows is excluded because the worker opens memory files with `O_NOFOLLOW`.

The other requirement is a writable `/mnt/memory`, so confirm that on the laptop and again on the Linux hosts. Each store appears at `/mnt/memory/<store-name>/`. Run the SDK worker (`EnvironmentWorker`) for this test, since the `ant` CLI worker does not mount memory stores. The SDK helpers also need `/bin/bash` at that exact path.